**Q: Do I really have to call the plugin usage endpoint once per day and merge the results to get a monthly view?**

No. Sending `starting_date` to the Claude API's Get Plugin Usage endpoint enables range-rollup mode, as on the `/skills` analytics endpoint. The response holds one row per entity, aggregated over the whole range:

```
GET /v1/organizations/analytics/plugins?starting_date=2026-02-01&ending_date=2026-03-01
```

`starting_date` is inclusive, is a UTC date in YYYY-MM-DD format, and can be no earlier than 2026-01-01. `ending_date` is exclusive, so this request covers all of February 2026. A request uses either `date` (a single day) or `starting_date` (a range), not both.